**`maxTurns` and `maxBudgetUsd` in the Claude Agent SDK**

`maxTurns` (TypeScript) or `max_turns` (Python) caps the number of turns in a Claude Agent SDK run, while `maxBudgetUsd` or `max_budget_usd` caps its spend. Neither limit applies unless you set it. When a turn reaches one of them, the run ends with a result message, and its subtype tells you which cap was hit: `error_max_turns` for turns, `error_max_budget_usd` for spend.

```python
from claude_agent_sdk import ClaudeAgentOptions

options = ClaudeAgentOptions(
    model="claude-sonnet-5",
    max_turns=8,
)
```